`InMeetingAICompanionController` is the controller that the Zoom Meeting SDK provides for managing AI Companion features inside embedded Zoom meetings. It is documented in the AI Companion reference of the partner-built Zoom plugin for Claude, which lives in Anthropic's knowledge-work-plugins repository on GitHub. With it, an app can check the status of AI Companion and see which features, such as meeting summaries, are available. In Android code, those two checks on a controller named `aiController` look like this:

```java
boolean isEnabled = aiController.isAICompanionEnabled();
List<AICompanionFeature> features = aiController.getAvailableFeatures();
```